If a staff member can't open a file in Google Drive, Claude can't open it for them either. This follows from how connectors (Claude's links to other systems) work: every person signs in with their own account, and Claude receives nobody's login just because a connector was made available. Two deliberate setups differ. One is a custom connector from an IT team or vendor that runs on a single shared login, so it reaches anything that login can. The other has IT authorize a connector one time for all staff, which is called enterprise-managed authorization.